Zoom OAuth errors 4733 and 4734 both involve the authorization code and have the same remedy. Error 4733, "Code is expired", arises because authorization codes have an expiration time of 5 minutes. Error 4734, "Invalid authorization code.", means the code is invalid. For either one, the OAuth error reference in the Zoom plugin for Claude says to regenerate the authorization code.